**Which OAuth value a Zoom App keeps on the server**

A Zoom App preparing an authorization request holds two related values. One of them, the challenge, travels along with that request. The other, the verifier, stays on the server, and the client should never see it. Together they make up a Proof Key for Code Exchange (PKCE) pair. The Zoom plugin in Anthropic's knowledge-work-plugins repository states in its Zoom Apps SDK OAuth reference that PKCE is required for all flows: "All Zoom Apps OAuth must use PKCE (Proof Key for Code Exchange)".